`permissions.blockReadsOutsideWorkingDirectories` (Claude Code v2.1.257 or later) affects Bash as well as Claude's file tools. While it is on, a Bash command that the shell parser can't trace triggers a permission prompt, even in `bypassPermissions` mode. Examples are a command that changes directory more than once and one that runs a subshell. The prompt appears even when the command names only paths inside your working directories. It doesn't apply when the command runs in the sandbox and the sandbox enforces the block.